# Code review: result handling in a TypeScript Agent SDK script

The submitted script uses the Claude Agent SDK for TypeScript and has several gaps:

```typescript
import { query } from "@anthropic-ai/claude-agent-sdk";

for await (const message of query({ prompt: "Fix the failing auth tests" })) {
  if (message.type === "result" && message.subtype === "success") {
    console.log(`Done: ${message.result}`);
  }
}
```

**`success` is trusted too readily.** When `is_error` is true, a `success` result holds an error in `result`, so this code would print `Done:` for a failure.

**Other subtypes are ignored.** `error_max_turns` means the turn limit was hit, and `error_max_budget_usd` means the budget limit was hit. Anything else needs a default branch.

**Nothing bounds the run.** Add `maxTurns: 30` to prevent a runaway session. For complex debugging, `effort: "high"` gives thorough reasoning.

**The session ID is lost.** Capture it from the `system` message with subtype `init`. After `error_max_turns`, that ID lets you resume with a higher turn limit.

**There is no try block.** A single-shot `query()` throws after yielding an error result. Connection or process failures yield no result message at all, so the exception is the only sign of them.

Revised version:

```typescript
import { query } from "@anthropic-ai/claude-agent-sdk";

let sessionId: string | undefined;

try {
  for await (const message of query({
    prompt: "Fix the failing auth tests",
    options: { maxTurns: 30, effort: "high" }
  })) {
    if (message.type === "system" && message.subtype === "init") {
      sessionId = message.session_id;
    }
    if (message.type === "result") {
      if (message.subtype === "success" && message.is_error) {
        console.log(`Error: ${message.result}`);
      } else if (message.subtype === "success") {
        console.log(`Done: ${message.result}`);
      } else if (message.subtype === "error_max_turns") {
        console.log(`Hit turn limit. Resume session ${sessionId} to continue.`);
      } else if (message.subtype === "error_max_budget_usd") {
        console.log("Hit budget limit.");
      } else {
        console.log(`Stopped: ${message.subtype}`);
      }
    }
  }
} catch (error) {
  console.log(`Session ended with an error: ${error}`);
}
```